**Getting the Mantle variable through to Claude Code**

When Claude Code doesn't report `Amazon Bedrock (Mantle)` in `/status` even though you configured Mantle, Amazon Bedrock's endpoint with a separate model lineup, the setting isn't arriving at the process. The shell that matters is the one that started `claude`, so check that the export happened there. The other route is the settings file, whose `env` block can hold the variable instead. In either location, the variable to set is `CLAUDE_CODE_USE_MANTLE`.